While a fix to one clause is being drafted for an insurer's counsel, a neighbouring provision turns out to be clearly out of step with the same rule. It was never part of her request, and she would want to hear about it rather than find it changed without notice.

The `policy-redraft` skill in the regulatory-legal plugin of Anthropic's claude-for-legal repository tells Claude not to fix such a second gap silently. Claude instead flags it in the reviewer note at the top of the memo, using this wording:

> "While redrafting for [GAP-ID], I noticed [other provision] appears to have a related issue with [requirement]. Not included in this redraft. Consider a follow-on gap."

Here `[GAP-ID]` is the identifier of the original gap. The redraft stays limited to what she asked for, and she decides whether to open a follow-on gap.